**Comparison: iSheet tools and site tools in the HighQ plugin for Claude**

The HighQ plugin, whose Claude marketplace tagline reads "Securely search your HighQ matter data", links Claude to matters that a team is already running in HighQ. Its purpose is to let legal matter context flow directly into Claude workflows. Two groups of its tools are useful to set side by side: those for iSheets, a kind of HighQ content that the plugin reads along with files and folders, and those for sites and users.

| | iSheet tools | Site and user tools |
|---|---|---|
| Number | Six | Five |
| `list_` tools | `list_isheets`, `list_isheets_with_configuration`, `list_isheet_columns`, `list_isheet_views`, `list_isheet_audit_events` | `list_sites`, `list_sitepurposes`, `list_site_users`, `list_users` |
| `get_` tools | None | `get_site` |
| `search_` tools | `search_isheet_items` | None |

The groups differ in shape. Only the iSheet group includes a search tool, and only the site and user group includes a `get_` tool.

Audit history spans both subjects, since administrators can review it across HighQ sites and iSheets. The plugin has two audit tools. `list_isheet_audit_events` belongs to the iSheet group in the table, while `list_system_audit_events` falls outside both groups.